MaestrIA, Benjamin Torralbo's home repair app from Anthropic's Built with Opus 4.7 Claude Code hackathon, starts with the user photographing a problem, describing it in voice or text, and sharing a location. Claude streams its reasoning in real time with animated bounding boxes over the photos. It then delivers a structured diagnosis: what's broken, the material, severity 1–5, and a project budget and time estimate. Next the agent renders a map of nearby maestros (skilled tradespeople) filtered by trade, while a second agent drafts a WhatsApp message to send.